**For a trial, we put a PostgreSQL pod in the `cma-server` namespace next to the servers. Will it survive removing self-hosted Claude Managed Agents from the cluster?**

No. The Kubernetes uninstall finishes by deleting two namespaces: `cma-server`, where the servers run, and `cma`, where the dispatcher and sandbox pods run.

```bash
kubectl delete namespace cma cma-server
```

Everything inside them goes too, and that includes a database running there, all the Secrets, and the `/workspace` volumes that hold the sessions' files. Location decides what happens to the database. One that lives outside those two namespaces isn't touched by the uninstall, while your trial pod sits inside one of them and is deleted. Save whatever you need from either namespace before you begin.